The Claude Tag Sentry connector can be verified with one question. Open a new thread in a channel where the connector is on and send:

```text
@Claude what can you access from this channel?
```

Claude replies with a list of what it can access, and Sentry appears in that list once the connector is live. Use a new thread for the check, because new threads pick up the connector on their own.